A new workspace is what it takes to start using a different encryption key with the Anthropic Terraform provider. The existing workspace keeps the key it was given, which can't be detached or replaced. Reconfiguring the key resource isn't an option either: from the moment any workspace uses an `anthropic_external_key`, one part of that resource is fixed, namely its `provider_config`. Review that argument before the first workspace starts using the key.